To save round trips, Kwame Mensah's home-made Model Context Protocol (MCP) client packs several calls into one array and uploads them together. It also has code for posting replies back to the server. He is porting it to the Streamable HTTP transport in MCP revision 2026-07-28 and needs to know which parts survive.

Neither part does. Every JSON-RPC message the client sends MUST be a new HTTP POST to the MCP endpoint, the server's single HTTP path (for example `https://example.com/mcp`). The body of each POST MUST be a single JSON-RPC request or notification, so three `tools/call` requests become three POSTs.

The client MUST NOT send JSON-RPC responses. In this revision the server does not send independent requests to the client; when it needs input, it embeds input requests inside an `InputRequiredResult`. Kwame deletes his batching and his reply code.